Where should the JWT for a Zoom Video SDK session be generated when the client is a React Native app? It must be generated on the backend and stay there as a backend task, not move into the mobile code. This requirement comes from zoom-video-sdk-react-native, a skill in the partner-built Zoom plugin of the anthropics/knowledge-work-plugins GitHub repository.